In a home-renovation planner, a user says that her kitchen is three metres wide, then asks which table would fit. The reply asks for the room's size. The developer checks the code and finds that each request contains only the newest thing the user typed.

The Claude Messages API is stateless, meaning that a request does not carry over anything from earlier requests. For a multi-turn conversation, the full history goes into `messages` every time. The exception is a conversation that uses a message thread.

```python
import anthropic

client = anthropic.Anthropic()
response = client.messages.create(
    model="claude-opus-5-6",
    max_tokens=1024,
    messages=[
        {"role": "user", "content": "My kitchen is three metres wide."},
        {"role": "assistant", "content": "Noted. What are you planning?"},
        {"role": "user", "content": "Which table would fit?"},
    ],
)
```

This Python SDK call includes both earlier turns, so the width is part of what Claude Opus 5.6 reads.